Where do exported spans go, which headers travel with each delivery, what do the spans contain, and which workspaces are included? In the Claude API, one object answers these questions for an OpenTelemetry destination, whose address is an OTLP/HTTP endpoint. That object is `TelemetryDestination`, and a GET request to the Retrieve a Telemetry Destination endpoint with a destination ID returns it.